Midway through a task, a network setup assistant on `claude-opus-5-5` is told to show the technician the exact firewall rule it drafted. What reaches the screen is a loose description of the rule.

The technician is reading a progress update, the note Claude Opus 5.5 writes as a `thinking` block between tool calls, returned here with `display: "updates"` and the `thinking-display-updates-2026-08-18` beta. The returned text is a summary of the note. It normally runs a sentence or two, though an app shouldn't depend on its length. Claude itself loses nothing, because a block sent back in a later request gives it the full note.

For wording that must be exact during a turn, such as code, the developer gives Claude a tool that sends the user a message, and the assistant passes the rule through that tool.